Budgeting tokens for a Messages API request that offers Claude more than one tool means counting what each tool adds. Take a request that includes the bash tool, which runs shell commands, next to a tool for editing files. Counting the editing tool's overhead and stopping there leaves out the rest of the tools. The rule for combining the text editor tool with other Claude tools is to include the additional token usage of all of them.